**How to Set Up the Spark Plugin for Contact and Category Cleanup**

Spark's plugin in the Claude marketplace gives Claude a connection to the user's inbox for reading, drafting, triaging and acting on email, calendars, meetings and contacts. These steps prepare it for organizing contacts and smart categories.

1. **Check the platform.** The plugin connects Claude to Spark on macOS or Windows.

2. **Add the plugin.** Its marketplace listing provides an "Add to Claude" link.

3. **Have Spark Desktop running.** The listing says that tools are discovered dynamically when Spark Desktop is running, which is how Claude sees what is actually available.

4. **Set the access level.** Open Spark Desktop > Settings > AI Agents. The levels are read-only, triage and send, and each account or shared inbox has its own. A user with three accounts makes the choice for each of them.

5. **Confirm that write access is enabled where contacts will change.** Write access is the permission that covers drafting, triage and contact management. Without it, Claude cannot manage contacts for that account.

6. **Ask for the cleanup.** The plugin lets Claude reclassify smart categories. For contacts, it lets Claude:
   - block or accept a contact
   - set a contact's category
   - mark a contact as important or primary
   - turn auto-summary on or off

A request such as "Block this sender and mark my manager as important" uses two of those contact actions in a single message.